Developers who want an app or agent to call Search, Extract, Responses, Task, Decisions or Monitor on the Parallel API can go through the `parallel-web` Python SDK, the `parallel-web` TypeScript SDK, or REST. The skill that covers building in these ways is `parallel-api`, one of those bundled with the Parallel plugin for Claude.